A marina-management vendor writes most of its code in PHP and sketched a process that would reconnect to the internal berth-allocation server for every request from its assistant. That server speaks the Model Context Protocol (MCP), and its tools are already declared as custom tools on an agent in Claude Managed Agents (beta).

Two parts of the sketch need to change. First, the SDK class that serves wrapped MCP tools from a self-hosted sandbox is `EnvironmentWorker`, and only the Python, TypeScript and Go SDKs include it. The `ant` CLI worker is no substitute, because it cannot register a custom tool implementation.

Second, the connection is long-lived. At startup the worker connects to the same MCP server whose tools were declared on the agent, and it holds that single MCP session open for as long as the worker runs.